The Vaadin plugin is an entry in the Claude plugin marketplace meant for building Vaadin applications. According to its listing, it supplies three kinds of reference help: lookups in the current Vaadin documentation, lookups in the Java API, and search of the Vaadin Directory for add-ons. These lookup and search features sit alongside a set of skills that the same plugin bundles for Vaadin development work.